**Workspace membership and federation rules**

Create Federation Rule (`POST /v1/organizations/federation_rules`, beta, Claude API) does not check whether the target service account belongs to the rule's workspace. That check happens at token exchange, when an external JWT is traded for an access token. Each exchange resolves one enabled workspace and is rejected unless the service account is a member of it. Membership of the default workspace is implicit. Rules that carry only the legacy `workspace_id` binding are an exception and do not enforce the membership requirement.